**Q: Our team lives in HubSpot, Figma and Slack. Can the Marketing plugin for Claude hook into those?**

A: All three are among the tools named for it. The Marketing plugin for Claude can be connected to outside tools via MCP (Model Context Protocol), and its listing on claude.com presents these connections as a way to get a richer workflow. Seven tools are given by name: Slack, Canva, Figma, HubSpot, Amplitude, Ahrefs and Klaviyo. The listing introduces them with the words "tools like", so the seven are offered as examples. Connecting tools is one of two setup steps it describes, the other being to configure your brand voice and style guide in local settings.